**When computer use first came to Claude Team and Enterprise, it ran in tasks started from the separate "Cowork" option, right?**

No. At its beta announcement on November 20, 2026, computer use on Team and Enterprise plans worked in the new Claude experience, meaning the setup where "Chat and Cowork unified" is turned on. Anthropic's changelog entry excluded two places by name: tasks started with the separate "Cowork" option, and Claude Code. Computer use here means Claude taking screenshots and working in member-approved apps. The Claude Code exclusion was later lifted by a December 10 update to that entry, which mentioned only Claude Code and did not address the separate "Cowork" option.